Database query optimization by a frontend developer, UI performance work by a backend specialist, and infrastructure automation by a junior engineer are three cases of people contributing outside their usual area or level. Each becomes possible, in Anthropic's argument, when AI agents handle whole development tasks alongside the developer, so that "the barrier to contributing across the full stack drops significantly." The examples come from Anthropic's claude.com article on the key benefits of transitioning to agentic coding.